**New to Inference hooks. If my server crashes or sends back an error, is the user's request automatically denied?**

It isn't treated as a deny. Inference hooks, offered only to Claude Enterprise organizations, classify these outcomes from your AI security server (the service returning verdicts) as webhook failures:

- timeouts
- any status other than 200, including redirects
- response bodies that are oversized or can't be parsed
- an endpoint Anthropic can't reach

A webhook failure is never converted into a deny verdict. What happens next depends on your organization's failure handling setting, which either blocks the affected request or file or lets it go ahead without inspection.

To reject something deliberately, respond with HTTP 200 and a deny verdict:

```json
{"action": "deny"}
```